**How to set a thinking budget for Claude Haiku 4.5 in Python**

Extended thinking is a deprecated Claude API setting that gives an earlier model a token budget to reason against before it answers. It is meant for models without adaptive thinking. These steps enable it on the Messages API with the Python SDK.

1. Pass `thinking` with the type `"enabled"` and a `budget_tokens` value.
2. Keep the budget at 1,024 tokens or above.
3. Set `max_tokens` higher than the budget, which leaves space for the answer.
4. Walk through `response.content` and treat each block according to its `type`.

```python
import anthropic

client = anthropic.Anthropic()

prompt = "A $120 jacket is 25% off and sales tax is 8%. What do I pay?"

response = client.messages.create(
    model="claude-haiku-4-5",
    max_tokens=16000,
    thinking={"type": "enabled", "budget_tokens": 10000},
    messages=[{"role": "user", "content": prompt}],
)

for block in response.content:
    match block.type:
        case "thinking":
            print(f"Thinking: {block.thinking}\n")
        case "text":
            print(f"Answer: {block.text}")
```

A `"thinking"` block keeps its content in `block.thinking`, and a `"text"` block keeps the answer in `block.text`. The budget of 10,000 clears the minimum and sits below the `max_tokens` of 16,000, so the request is valid.

Treat the first budget as a starting point. Short tasks can begin close to 1,024 tokens, while complex tasks should begin at 16,000 or higher, with `max_tokens` raised to stay above. After each run, check `usage.output_tokens_details.thinking_tokens` in the response, which reports how many tokens went to thinking, and adjust from what you see.